`terraform init` followed by `terraform apply` with five `-var` flags applies the Google Cloud setup file for Enterprise Frontier Safeguards (beta) customer-owned storage. The Claude Console dialog displays both commands already filled with your values.

```bash
terraform init
terraform apply \
  -var "project_id=acme-claude-storage" \
  -var "project_number=123456789012" \
  -var "organization_id=8a3f2c1e-5b7d-4e9a-a1c6-2f4e8d0b7c35" \
  -var "bucket_name=acme-claude-retention" \
  -var "region=us-east5"
```

Hold on to the apply command and the entire folder. The Console no longer displays the command after the test passes or the bucket is activated.